At a small rural school, one science specialist sees first graders, fourth graders and seventh graders in the same week, and a single style of closing check does not fit them all. The `k12-lesson-plan-creation` skill in Anthropic's anthropics/k12-teacher-skills repository varies the science exit ticket, the one item that ends a lesson, by grade band:

- Grades K–2 get a drawing or an oral prompt.
- Grades 3–5 explain a new small phenomenon, not the one they investigated, using what they figured out that day.
- Grades 6–12 return to their opening quick-write and self-assess what evidence changed their thinking.

Her first graders would therefore draw or talk, her fourth graders would explain something they had not investigated, and her seventh graders would revisit what they wrote at the start of class.